# Questions About Evaluating Shorter Claude API Responses

An eval here means a scored set of test tasks used to compare two versions of an application built on the Claude API.

**Why test an output shape at all, if it only removes filler?**
An output shape, a specified format for Claude's response, does not always remove filler alone. It can cut content that the task depends on. A format that limits a diagnosis to one line might omit a needed step, and the eval is how that loss shows up.

**Is a scripted conversation enough for a multi-turn agent?**
Fixed user turns do not react to what the agent said. Shorter replies change what the user sees, which can change what the user says next and how the task proceeds. The measurement needs an eval in which user turns respond to the replies.

**Do changes that cost nothing extra need the same scrutiny as a paid one?**
Yes. Fast mode, set with the `speed` field, speeds up output for a higher price. Fewer output tokens, reached through an output shape or a lower effort level, shorten the same output-writing time with no added cost. Effort sets how many tokens the model spends, and a lower level trades away some capability. Both alternatives need the eval as much as fast mode does.

**How should the results be presented?**
Show the gain from the no-added-cost changes on their own beside the fast mode result, so that the paid option is compared with what was available without paying more.